**Got a server error while revoking a Claude API key. Is the key dead or not?**

My cleanup script called the revoke endpoint and got a 5xx back. I figured the key was gone anyway, so the script logged the error and moved on. Is that safe?

**Answer:** No, don't treat the key as revoked. When the Claude API's Revoke API Key endpoint, `POST /v1/organizations/api_keys/{api_key_id}/revoke`, returns a 5xx error, the API key might still work. The right response is to send the same revoke request again, so change your script to retry on a 5xx instead of skipping ahead. A successful call returns HTTP 200 with an `APIKey` object. Revoking a key sets its `status` to `archived` and causes requests that use it to be refused, and that step can't be undone.